The Helium 10 plugin is, according to its Claude marketplace listing, "Built for active brands with real account data across Research, Ads, and Commerce." The listing also says the plugin makes Helium 10 a native part of Claude workflows, so users do not switch between dashboards or export a single file. Using it requires an active Helium 10 Diamond plan.